"Do we have to ask someone to unlock this for us?" The question comes from the only backend engineer at a recipe app, who wants an agent to work through hundreds of submitted recipes in stages. He has been holding the project until he knows whether his small team qualifies.

He can start now. Dynamic workflows in Claude Managed Agents are on for every team. A dynamic workflow lets an agent run many agents in phases as a background workflow run, which suits hundreds of documents or many sources.

Being available to the team is separate from being configured on an agent. He still sets `multiagent: {type: "multiagent_20261001", workflows: {type: "enabled"}}` on the agent and writes a line in its system prompt that says when to start a workflow run. After that, each session references the agent by its stored ID.